**What the agent loop wraps in a computer use integration**

An agent loop encloses two pieces of an integration with Claude Platform's computer use toolset, `computer_toolset_20260801`. The first is the set of action handlers, the functions that perform member actions such as `screenshot` or `left_click`. The second is tool-call processing, which runs the calls in a response and builds their `tool_result` blocks. The loop sends those results back to Claude and repeats, ending when a response has no member tool calls. Writing it is the last of four implementation steps.